**Diagrams inside retrieved results**

*Our manuals are full of diagrams. Can I embed one in a Claude API search result so it travels with the passage?*

No. A `search_result` block, which packages your content with a source and title for citation, supports only text. Its `content` array takes text blocks, and images or other media aren't supported inside it. What you can do is send the diagram as a separate image block at the top level of a user message, where search results may sit alongside any other content block. That option isn't available within a single tool result: if a `tool_result` contains a search result, all of its blocks must be search results, so an image can't be added there.